A novel-editing assistant on Claude Sonnet 4.6 caches the chapter pasted into the first message. After a few turns, a scheduler raises Claude's reasoning allowance "because the conversation is deeper now", and at that turn the cache reads drop to zero.

The allowance is `budget_tokens` in extended thinking, which is deprecated on Claude Sonnet 4.6. Any change to it makes cached messages miss, and cached tools and system prompts can miss too. A measured conversation on Claude Sonnet 4.6, with a cache breakpoint in the first message, shows the pattern. The first request, with a budget of 4,000, wrote 1,370 tokens. The second kept 4,000 and read all 1,370 back, writing none. The third moved to 8,000, read nothing, and wrote the 1,370 tokens again.

The fix is to drop the scheduler and hold one `budget_tokens` value for the whole conversation.